Anthropic's webinar page for "How legal teams put Claude to work" reports that, over the few months before the session, in-house legal teams and law firms had been using Claude Cowork on document work that the page describes as eating the week. The tasks it names are contract review, redlining, extraction and drafting.